**Q: I've turned on context management so old function results can get cleared. Is there any way to see how many tokens the conversation had before that happened?**

Yes. The response from the Claude API's beta `POST /v1/messages/count_tokens` endpoint has a `context_management` field holding information about the context management applied to the message. Context management is the request setting that controls how Claude manages context across multiple requests, such as whether function results are cleared. The response field is either a `BetaCountTokensContextManagementResponse` object or null, so check for null before reading from it. Inside the object, `original_input_tokens` is the number you want: the original token count before context management was applied.